**Model profile: Claude Fable 5.1 (`claude-fable-5-1`)**

*Standing.* This is the previous Fable. Anthropic still serves it and it can be requested by id, but new work should go to `claude-fable-5-2`.

*Lineage.* It followed Claude Fable 5 without changing tier or per-token price, which stayed at $10 input and $50 output per MTok.

*Where it beat its predecessor.* Claude Fable 5.1 is stronger than Claude Fable 5 at:
- agentic coding that runs for a long time
- research that takes many steps
- vision and computer use
- retrieval from long contexts
- knowledge work on documents, spreadsheets and slides

*Features that arrived with it.* `effort` can be set per message, so one hard turn need not raise effort for a whole conversation. System messages can be scoped to a turn with `clear_at`. Setting `thinking.display: "updates"` yields progress updates. Content provenance was added as well.

*What it does not offer.* There is no Priority Tier for this model.

*Retention requirement.* Claude Fable 5.1 is a Covered Model, meaning 30-day data retention is required. An organization configured for zero data retention (ZDR) receives `400 invalid_request_error` unless Anthropic has expressly authorized ZDR. Changing Fable versions does not avoid the error: Claude Fable 5 returns it to ZDR organizations too, and so does Claude Fable 5.2, which is also a Covered Model with the 30-day requirement.

*Checking live limits.* The Models API reports the current figures, shown here with the Python SDK:

```python
m = client.models.retrieve("claude-fable-5-1")
m.max_input_tokens   # context window
m.max_tokens         # max output tokens
```

Claude Fable 5.1 has a 1M context by default and 128K max output.